**My Managed Agents session had a cap of `"50"` but it stopped with `list_cost` at `"53"`. Isn't a hard cap supposed to be hard? Was I overcharged?**

No billing error occurred; a 50-cent cap pausing at 53 cents is expected. Claude Managed Agents (beta) checks the budget before each model request and never in the middle of one. The request that pushed the total over was admitted while the session was still below the cap, so it ran to completion.

As a result, `list_cost` (the session's spend at public list rates, reported in cents) lands at or a fraction past `max_list_cost` on a paused session. After the total reaches the cap, every thread pauses before making its next model request.